`client.beta.files.list({ scope_id, betas })` in the TypeScript SDK can be iterated with `for await` after a Claude Managed Agents (beta) turn completes. Each entry exposes `id`, `filename`, `size_bytes` and `downloadable`. The listing includes the input files mounted into the session, so entries that are not `downloadable` are skipped. `client.beta.files.download` retrieves the content of the rest:

```ts
for await (const f of client.beta.files.list({
  scope_id: session.id,
  betas: ["managed-agents-2026-04-01"],
})) {
  if (!f.downloadable) continue;
  console.log(f.filename, f.size_bytes);
  const resp = await client.beta.files.download(f.id);
  const text = await resp.text();
}
```